**Claude Code authentication methods**

Claude Code supports several authentication methods, and the right one depends on the setup. An individual user can log in with a claude.ai account. A team has more choices: Claude for Teams or Enterprise, the Claude Console, or a cloud provider. Amazon Bedrock, Google Cloud's Agent Platform and Microsoft Foundry are examples of cloud providers that a team can use to authenticate Claude Code.